No client code has to start or shut down the thread in which a Claude Managed Agents (beta) agent consults its advisor model. The platform creates one per consultation, and it ends by itself after finishing. What it produces reaches the primary thread as an `agent.thread_message_received` event. A client can recognize this activity by checking `agent_name` on the thread's lifecycle events and `from_agent_name` on the delivery event, since both contain the reserved name `anthropic.advisor`.